During a post-incident review, an on-call engineer at a payments startup describes how one machine crashed and every assistant connected to its older Model Context Protocol (MCP) server had to start over from the opening exchange. Her manager asks whether that was a bug.

SEP-2575, "Make MCP Stateless" (created 2025-06-18), describes it as a weakness of the stateful model. When the server instance handling a session fails, the session state is lost. The client must detect the connection failure, reconnect, likely to a new instance through the load balancer, and perform the entire initialization handshake again. The SEP calls this disruptive and inefficient, and says it adds complexity around "resumability". It proposed removing that handshake in favor of stateless alternatives. As the Final SEP is a historical record, her action items should reference the current MCP specification.